**An alert that went quiet after an upgrade**

After upgrading his self-hosted runners for Claude Code, Wei finds that a log alert never fires anymore. His script searches the orchestrator's output like this:

```bash
grep 'retryable=true:'
```

Claude Code 2.1.318 (November 4, 2026) changed two of the self-hosted runner orchestrator's log lines:

- `ok session=…` now prints at every log level on stdout. It used to print at debug level only, on stderr. It carries `reason=…` after `jti=…`.
- `nack session=…` now ends its fields with `reason=…`, placed after `retryable=…`.

The release warned that scripts matching `retryable=true:` or `retryable=false:` need updating. Because `reason=…` follows the `retryable` value, Wei drops the colon from his pattern:

```bash
grep 'retryable=true'
```

Any script of his that reads `ok session=…` lines from stderr must switch to stdout, where they appear without debug logging turned on.